**Measuring the gap between list price and discounted cost per project**

Every row of a Usage and Cost Analytics API cost report carries two money fields. `list_amount` is what the usage costs at list prices, and `amount` is the cost after discounts and before any credits. Subtracting one from the other shows the discount on each claude.ai project. The grouping used here, by project and project tag, is in beta and open only to Claude Enterprise organizations.

This Python SDK script reads its Analytics API key from `ANTHROPIC_API_KEY` and covers November:

```python
from decimal import Decimal
import anthropic

client = anthropic.Anthropic()

rows = client.beta.organization.analytics.cost.list(
    starting_at="2026-11-01T00:00:00Z",
    ending_at="2026-12-01T00:00:00Z",
    group_by=["claude_project_id", "tags.claude_project[cost_code]"],
    limit=1000,
)

for row in rows:
    gap = Decimal(row.cost.list_amount) - Decimal(row.cost.amount)
    print(row.group.claude_project_id, gap / 100)
```

Both fields are decimal strings in cents, which is why the script divides by 100. For a row with `list_amount` of `"96000.000000"` and `amount` of `"86400.000000"`, the gap is $96. To examine a different month, replace `starting_at` and `ending_at` together. The key `cost_code` is a stand-in for your organization's own tag key.

One exclusion affects how to read the result. If the organization is on a seat-based Enterprise plan, usage covered by seats is left out of `list_amount` and out of `amount`, so the comparison says nothing about that usage.

The `for` loop sees all rows, because the SDK requests each page on its own, as the `ant` CLI does. Rewriting the script around cURL means handling pages by hand: resend the request with `page` equal to the previous response's `next_page`, and continue until `has_more` is `false`.